# How to Probe a Zoom Team Chat Backend with curl

The Team Chat preflight runbook in the partner-built Zoom plugin (repository anthropics/knowledge-work-plugins) recommends testing the backend from the command line before debugging in a browser. These steps apply to the demo app that the runbook covers.

**Step 1: Know the current routes.** The demo pages are `/team-chat/user-demo` and `/team-chat/bot-demo`. The API path `/team-chat/api/*` should resolve through the app's routes and the reverse proxy.

**Step 2: Send three requests.** Fill in your host and port, then run:

```bash
TEAM_CHAT_BASE_URL="http://YOUR_HOST:YOUR_PORT"

curl -sS "$TEAM_CHAT_BASE_URL/team-chat/api/config"
curl -sS -i "$TEAM_CHAT_BASE_URL/team-chat/api/bot/token"
curl -sS -i "$TEAM_CHAT_BASE_URL/team-chat/api/channel/list"
```

**Step 3: Compare the responses with what the runbook expects.** The `api/config` response shows the required flags as configured. From `api/bot/token` you should get JSON, either a 200 or an actionable 4xx, and never an HTML 404 page. A healthy `api/channel/list` answers with data or with validation errors instead of a generic 404.

**Step 4: Follow up on any 404.** When the bot token request returns 404, the runbook's decision tree says to check the token URL (`/oauth/token`) first and the proxy path second. When every channel API returns 404, it diagnoses a route mismatch between an old UI and new backend routes.

**Step 5: Repair stale routes.** If the browser is calling the old `/api/channel/*` routes and receiving 404, there are two remedies: update the frontend, or keep compatibility routes in place.